"Does it pass?" and "is it right?" are different questions to put to the expected answers in a Claude eval. For the first, submit the gold answer to the eval's own grader and see whether it earns a pass. For the second, choose a sample of ten cases and work out the answers afresh, independently of the stored ones. An eval audit lists these as two checks: that a reference solution exists and passes, and that ground-truth labels are correct.